**Tool functions under the runner can't say "still running"**

A tool function is the code that Anthropic's SDK tool runner (beta) executes when Claude calls a tool. It returns its result as a string or, depending on the SDK, as text, image or document content blocks. It cannot return a result that tells Claude the work is still in progress. That limit rules out recreating the Messages API's async tools, which let Claude work during a slow tool, from inside the runner; they need your own loop.